# What the browser use tool is

The browser use tool on Claude Platform gives Claude a way to open webpages, read them, and act on them inside a browser that your own application runs. Claude has two views of a page. The first is structural: the accessibility tree, individual elements, forms, and tabs. The second is visual: screenshots and viewport coordinates.

Anthropic defines the tool as a client toolset. A toolset bundles several tools, called members, behind a single declaration. Placing one `browser_toolset_20260801` entry in the `tools` array of a request makes 27 members available by default. Among them are `navigate`, `read_page`, `left_click`, and `screenshot`. Four further members become available once you enable the optional ones.

The word "client" tells you where the work happens. Claude asks for an action, and your application carries it out using its own browser automation. No part of that execution takes place on Anthropic's side. The component in your application that drives the browser and produces tool results is called the executor.

This arrangement shapes how data is handled. The browser use tool is eligible for zero data retention (ZDR), although restrictions apply to Covered Models. Since the tool is client-side, Anthropic neither performs the browser actions nor keeps page content beyond standard API handling.

One availability limit applies when choosing where to build: Claude Managed Agents doesn't currently offer the browser use tool.